**Q: The gift pyramid Claude made tells me how many gifts we need, but my committee keeps asking whether 18 months is enough. Can it handle timing too?**

Yes, as a follow-up in the same Claude app conversation. A gift pyramid is a snapshot of gifts and prospects by tier, while feasibility is really about time. Ask Claude to turn the pyramid into a cultivation timeline, which stretches each tier across the months it typically takes to cultivate a donor and close. A prompt that works: "For each tier, give me a rough cultivation timeline, meaning how long from first real conversation to close, and lay it out so I can see whether an 18-month campaign is realistic given where our pipeline actually is today."